**Q: I found a RUNBOOK.md under the Zoom plugin's Linux Meeting SDK folder. Am I right that the skill needs this file in order to work?**

No. The file at `skills/meeting-sdk/linux/RUNBOOK.md`, inside `partner-built/zoom-plugin` in Anthropic's knowledge-work-plugins GitHub repository, describes itself as "an operational convention (recommended), not a required skill file." The skill's entrypoint is `SKILL.md`. RUNBOOK.md holds the "Meeting SDK Linux 5-Minute Preflight Runbook," a short set of checks to run before you start deep debugging of a Zoom Meeting SDK integration on Linux. The Zoom plugin is a Claude plugin for planning, building and debugging Zoom integrations, and this runbook is one of its reference files.